The legal-clinic `memo` skill, published in Anthropic's anthropics/claude-for-legal repository, has Claude load context before it scaffolds a case analysis memo. Practice areas, jurisdiction and supervision style come from the plugin's configuration file:

```
~/.claude/plugins/config/claude-for-legal/legal-clinic/CLAUDE.md
```

For the facts of the case, the skill directs Claude to two other materials, the intake summary and the case notes.